The theme-factory skill is a toolkit for styling artifacts with a theme. It lives in Anthropic's GitHub repository anthropics/skills, at `skills/theme-factory/SKILL.md`. A skill is a folder of instructions, scripts and resources that Claude loads dynamically for specialized tasks. This one covers slides, docs, reports, HTML landing pages and similar artifacts. It offers 10 pre-set themes of colors and fonts that can be applied to any artifact, and it can also generate a new theme on the fly.